**Create Plugin Version with cURL**

Create Plugin Version uploads a new version of an organization-owned Plugin as `multipart/form-data`, with each file part named `files[]`. The credential must be an Admin API key with the `write:plugins` scope, sent as a bearer token:

```bash
curl https://api.anthropic.com/v1/organizations/plugins/$PLUGIN_ID/versions \
    -H 'Content-Type: multipart/form-data' \
    -H 'anthropic-version: 2026-10-21' \
    -H "Authorization: Bearer $ANTHROPIC_API_KEY" \
    -F 'files[]=@/path/to/file'
```

Since this call omits the optional `anthropic-beta: ce-plugins-2026-09-01` header, it must send `anthropic-version`. The Plugins API is available only to Claude Enterprise organizations, not to Claude Platform (Claude Console) organizations or those with HIPAA readiness enabled.